**API calls through the self-hosted Agent Proxy**

Claude Code's self-hosted Agent Proxy decrypts a session's API calls to Anthropic, which include model calls, claude.ai connector calls, and the session's transcript. On some API routes, model calls included, it redeems the session's token for its Anthropic token, one the Anthropic API accepts directly. An exception exists for a session whose tokens also work without the proxy, such as on a runner that registers directly: the proxy can pass that connection through without decrypting it.